`refused_host` is a failure kind in Claude Desktop's EDR (endpoint detection and response) install events. Claude Desktop or its Windows VM service declined, and the install script didn't run. Check the device management settings and the package's location. Common reasons are `not_machine_managed`, `config_invalid`, `vendor_not_named`, `path_unresolvable`, `path_unreadable`, `path_bad_size` and `flag_state_unknown`. The last one means the app couldn't recently check Anthropic's switch for the integration, and it doesn't occur in a fully third-party deployment.